**Briefing: safeguards in the clinical-note-extract skill**

*Subject.* The clinical-note-extract skill (`clinical-note-extract-skill`) belongs to the healthcare plugin in Anthropic's anthropics/healthcare GitHub repository. It extracts structured data from clinical notes against a user-defined schema, cites a span of the note for every value and records each absence as an explicit null.

*Untrusted input.* The `extract-batch.js` workflow treats note text as untrusted, so the `note-extract-worker` agent that it runs for each note has no tools. Each note yields one schema-enforced record of what the worker read, and checking is left to the later validation step.

*Missing connectors.* A `terminology` check deduplicates `(check.via, value)` pairs over all records, looks each pair up through the connector that answers to `via` and attaches `{code, code_status, display}`. Without such a connector the field is marked `code_status: "unvalidated"`.

*Visible failures.* The report lists one row per (note, field) under the columns `note_id | field | value | presence/temporality/experiencer | span | check`. A completion summary follows, with counts of requested, populated and null fields, passes and flags per `check.kind`, and the name of any terminology `via` that lacked a connector. The skill's instruction reads: "Never let a failed check or unverified span pass silently."

*Stored output.* Claude offers to write the records and report to `~/.claude/data/healthcare/clinical-note-extract/<run-id>/`, which is local working state and not an archive. Extracted records carry whatever PHI (protected health information) the source notes held. Claude is therefore told not to copy the directory to shared drives or external systems without the user's explicit instruction, and to tell the user that it can be deleted once they have what they need.